A plugin that a QA engineer installed keeps getting its tool calls refused in Claude Code. His organization is under HIPAA, so he suspects the built-in enforcement, tries to switch it off from the plugin command, and then edits his own settings file. Neither attempt changes anything.

The refusals come from `hipaa-default`, a mod shipped inside Claude Code that holds calls from mods and settings hooks to what an administrator blocked or denied. Only one setting turns it off, and it must be under `enabledPlugins` in managed settings:

```json
{
  "enabledPlugins": {
    "cc-plugin-hipaa-default@builtin": false
  }
}
```

No other settings file turns the mod off, which is why his edit had no effect, and `/plugin disable` does not turn it off either. The change has to be made in managed settings.